A large language migration needs to know which files to move first, and in the Claude Code Migration Kit a single file, the dependency map, sets that order for all the work. Both the work manifest and the rulebook's package map draw on it. Since nothing has to exist beforehand, building it is Step 1 and can begin right away. The prompt that produces it is `prompts/01-dependency-map.md` in the GitHub repository anthropics/code-migration-kit-with-claude-code.